Say an agent is mid-session and its client sends a secret in a form-encoded request body, but the vault credential only allows substitution in headers. Claude Managed Agents (beta) lets you fix this while the session keeps running. Update the environment variable credential with `{"injection_location": {"body": true}}`. The header setting is untouched, because `injection_location` updates merge field by field. Like a rotated secret, the new setting arrives through credential re-resolution without a restart, and it governs the outbound requests that the session makes afterward.